A camera share (a second camera shared into the session) might benefit from pan-and-scan, according to the Zoom plugin's Windows example for the Zoom Video SDK. For that reason `ScreenShareManager` picks the video aspect from the share type before subscribing to a starting share. Every other share type, such as a desktop or window share, keeps `ZoomVideoSDKVideoAspect_Original`, while `ZoomVideoSDKShareType_Camera` switches to `ZoomVideoSDKVideoAspect_PanAndScan`:

```cpp
if (type == ZoomVideoSDKShareType_Camera) {
    aspect = ZoomVideoSDKVideoAspect_PanAndScan;
}
```